Member sponsorship in the Model Context Protocol (MCP) project follows one of two routes. A candidate can be sponsored by two people who are Members or Maintainers, provided they come from different organizations. Alternatively, a single Core Maintainer or Lead Maintainer can act as sponsor. Approval is by no-objection, which means that existing Members raise no objection within 7 days of nomination.